Claude Code can react to an event through a settings file or through a function running inside Claude Code itself. If the reaction is a shell command, HTTP request, or prompt configured in a settings file, it is a "settings hook". If it is a JavaScript or TypeScript handler function in a mod, a plugin that changes how Claude Code looks and behaves, it is the mod's hook. Claude Code calls both kinds hooks.